**`harness_paths`: naming the eval harness**

`harness_paths` is a list of the harness files, such as the eval runner and grader scripts. It belongs to `_state.json`, the state file of the `/claude-api hillclimb` workflow, which improves a Claude-powered app over repeated eval rounds.

```json
"harness_paths": ["eval/run-eval.mjs", "eval/grade.mjs"]
```

Its neighbor `harness_sha` has a single author: the runner writes it when invoked with `--approve-harness`. Never edit `harness_sha` by hand.